The Instrument Data to Allotrope skill, which converts raw lab instrument files into standardized formats, is distributed as a ZIP file that you download. It works in two products. In Claude.ai, the ZIP is uploaded either by an Organization Owner on a Team or Enterprise plan or by an individual user. In Claude Code, the ZIP is unzipped into a skills folder on your own computer.